After reading about six ways to cut Claude API spend, a team lead at a travel-booking company plans to enable all of them on Friday, check one sample run, and ship.

An eval with repeated trials is the safer route. An eval is a fixed set of tasks with expected answers, and a trial is one pass through it. The Claude Cookbook guide "Cost Optimization on the Claude API" (August 9, 2026) added each lever in isolation to a cached Sonnet agent at medium effort and ran it twice against 10 claims, recording passes, requests and dollars per task. Levers that look promising in theory can hurt in practice. Tool search scored 8/10 and 9/10 while costing more, and compaction scored 10/10 and then 9/10. Testing levers separately does not show whether two of them compound; that takes a sweep of every combination.